The strategic-value screen in the `/ip-legal:invention-intake` skill (ip-legal plugin, Anthropic's claude-for-legal repository) tests an invention against three patent strategies. For an offensive strategy, building to assert, it asks whether the asset is assert-worthy and whether the competitive landscape is one where you would want to sue; a narrow, easily designed-around patent has lower offensive value than a broad mechanism claim. For a defensive strategy, building to protect FTO (freedom to operate), it asks whether competitors file in the area, since a defensive filing where nobody files is wasted spend. For licensing or revenue, it asks who would pay and under what circumstances.